# The Legacy Token Usage Report for Claude Enterprise

Get Token Usage Over Time is an analytics endpoint of the Claude API, reached at `GET /v1/organizations/analytics/usage_report`. It reports how many tokens an organization used across a date range. The range is divided into time buckets, which are equal intervals of a minute, an hour or a day. Each bucket can be left as one total or broken down by one or more `group_by[]` dimensions, such as product or model.

Two conditions control access. The organization must be on a Claude Enterprise plan, and the API key making the call must carry the `read:analytics` scope.

Bucket size comes from the `bucket_width` query parameter. The number of buckets on one page comes from `limit`, whose minimum is 1 and whose default and cap change with the width:

| `bucket_width` | Interval | Default `limit` | Maximum `limit` |
|---|---|---|---|
| `1d` (default) | one day | 7 | 31 |
| `1h` | one hour | 24 | 168 |
| `1m` | one minute | 60 | 256 |

A request that sets neither parameter therefore gets daily buckets, at most seven per page. At the hourly cap of 168, a single page covers one week.

The endpoint is marked legacy. It belongs to the older Claude Enterprise usage and cost reports, and a new integration should call `GET /v1/organizations/analytics/usage` in the Usage and Cost Analytics API. Teams that already depend on `usage_report` have a guide for the move, titled "Migrate from the Claude Enterprise usage and cost reports".